**In what order does the plugin list come back, and do I need a separate call per marketplace?**

One endpoint covers them all. `GET /v1/organizations/plugins` in the Claude Enterprise Plugins API returns plugins from the organization's marketplaces and from members' personal marketplaces, sorted by `created_at` descending, so the newest come first. Call it with an Enterprise Admin API key that has the `read:plugins` scope. The Anthropic Python SDK requests additional pages automatically as you iterate:

```python
client = anthropic.Anthropic()

plugins = client.organization.plugins.list(owner_type="organization", limit=20)

for plugin in plugins:
    print(f"{plugin.id}: {plugin.name}")
```

This example filters to organization-owned plugins. Omit `owner_type` to include member-owned ones too.